**My machine has both `HTTPS_PROXY` and `https_proxy` defined with different values. I assumed uppercase always wins in Claude Code. Right?**

For that pair, the lowercase name wins. Claude Code accepts proxy environment variables in both cases and goes with the first one it finds set, checking in this order:

1. `https_proxy`
2. `HTTPS_PROXY`
3. `http_proxy`
4. `HTTP_PROXY`

On your machine, then, the address in `https_proxy` is the one Claude Code uses, and the value in `HTTPS_PROXY` is passed over. The order also means that either HTTPS variable outranks both HTTP variables. If only `http_proxy` and `HTTP_PROXY` are set, `http_proxy` is used.